Section 8.4.3, "Reporting Unanticipated Problems to Participants", belongs to the NIH/FDA clinical trial protocol template in Anthropic's clinical-trial-protocol skill. It asks the protocol to describe how participants will be informed about unanticipated problems (UPs) on an individual or aggregate level. The writer includes content there if it applies to the trial and otherwise notes it as not applicable.